Sometimes a Claude API call cannot be moved out of the cloud sandbox where an agent's code runs. If that sandbox has `limited` networking in Claude Managed Agents (beta) and the call is one the API restricts, the usual remedy of relocating it is unavailable. The alternative to investigate starts from the call's credential: identify the Claude organization that owns it, then check whether you can trust that organization.